**A letter to a new teammate about a prompt-cache bug that three reviewers approved**

Hello Ines,

You asked how our Claude API support bot could lose its prompt cache when everyone who read the change signed off. Caching depends on the exact bytes of the prompt prefix, and reviewers read code rather than bytes. Serialization that comes out differently from call to call, a library that reorders keys or fields, and a value that holds steady inside one request but shifts by the next all look harmless on the screen. They become visible when real consecutive payloads are compared.

You can make that comparison by hand. Record the complete JSON body of several requests in a row, remove the `cache_control` markers (the breakpoints that say where to cache), and diff each request against its neighbor. Within the region the two share, the first difference you find is where the cache broke.

On platforms that have it, cache diagnostics does the same comparison on the server, with no payload logging. Nothing happens until you opt in, and the opt-in goes on every request:

```json
// first request
"diagnostics": {"previous_message_id": null}

// each later request
"diagnostics": {"previous_message_id": "<id of the previous response>"}
```

One mistake to avoid: adding the object only to the request you are suspicious of. If the request before it left `diagnostics` out, you will typically get `previous_message_not_found` and no comparison. The same result typically appears when the previous request ran in another workspace or is too old.

Best,
Tomas